Devon, a second-year student new to a criminal defense clinic, wants to change how the clinic's AI tools behave and tries `/legal-clinic:build-guide`. It stops. This skill, part of the legal-clinic plugin in Anthropic's claude-for-legal repository, is for supervising attorneys only, because it configures how the student-facing skills behave. Its first step is to read the Role under `## Who's using this` in this file:

```
~/.claude/plugins/config/claude-for-legal/legal-clinic/CLAUDE.md
```

If the role is not "Supervising attorney," the skill explains why and goes no further. A student like Devon is told to run `/legal-clinic:ramp` to onboard, or to ask the supervisor to author a guide for the clinic. A supervisor who hits the same stop is told to make sure the practice profile role is set to "Supervising attorney" in `/legal-clinic:cold-start-interview`.